The confirm dialog template in the `build-mcp-app` skill (`mcp-server-dev` plugin) shows a message above two buttons, Cancel and Confirm. Its tool is expected to return text content holding a `message` and an optional `confirmLabel`:

```
{ content: [{ type: "text", text: JSON.stringify({ message, confirmLabel? }) }] }
```

When `confirmLabel` is present, it overrides the text on the Confirm button. Pressing Cancel sends "Cancelled." as a user message, and pressing Confirm sends "Confirmed."